`str_replace` failures in the Claude API's text editor tool (`str_replace_based_edit_tool`) come in two match-related forms: the old text fits several locations, or it fits none. Your application reports each in a `tool_result` block with `"is_error": true`. For no match, an example message is "Error: No match found for replacement. Please check your text and try again." The several-matches case can look like this:

```json
{
  "role": "user",
  "content": [
    {
      "type": "tool_result",
      "tool_use_id": "toolu_01A09q90qw90lq917835lq9",
      "content": "Error: Found 3 matches for replacement text. Please provide more context to make a unique match.",
      "is_error": true
    }
  ]
}
```